Working in Claude with Google Ads, Google Analytics, Google Business Profile, Google Search Console or YouTube is supported by one Claude marketplace plugin, its listing says. The same listing names Facebook Ads (Meta Ads), Instagram, TikTok, LinkedIn, Pinterest, Snapchat, Amazon Ads and Microsoft Advertising (Bing), along with Shopify, Klaviyo, HubSpot and Salesforce. All seventeen appear as supported platforms of Supermetrics Marketing Analytics.